`RequireTls` is the bucket policy statement that forces encrypted transport on a customer-held Amazon S3 bucket for Anthropic's Enterprise Frontier Safeguards (EFS). Defined in the CloudFormation template, it denies every S3 action, for every principal, on both the bucket and the objects in it whenever `aws:SecureTransport` is `"false"`. All access therefore has to use TLS.

```yaml
- Sid: RequireTls
  Effect: Deny
  Principal: "*"
  Action: "s3:*"
  Resource:
    - Fn::Sub: "${RetentionBucket.Arn}"
    - Fn::Sub: "${RetentionBucket.Arn}/*"
  Condition:
    Bool:
      aws:SecureTransport: "false"
```